Each time Omar restarts the gateway, his dashboard shows a warning about keeping it off the public internet. He is the network administrator at an engineering firm, he has confirmed that the service sits on a private address, and he keeps rechecking firewall rules.

The line says nothing about his particular network. Claude apps gateway writes one `WARNING` line with this reminder on every start, whatever the network setup.

If Omar wants the line gone, he can lower the verbosity of the operational log in the gateway's environment:

```bash
CLAUDE_GATEWAY_LOG_LEVEL=error
```

That choice has a cost. His log collector then gets only the operational log's `ERROR` lines, so every other warning disappears along with the reminder. Audit events, the JSON records of security-relevant events, are still emitted at that level.